**Which knobs control MCP servers org-wide in Claude Code? And which telemetry covers them?**

Four managed controls restrict MCP servers as a route for session content to leave a machine. Three are keys in Claude Code's managed settings: `allowedMcpServers`, `allowManagedMcpServersOnly` and `deniedMcpServers`. The fourth is the `managed-mcp.json` file.

On the recording side, three OpenTelemetry events apply. `mcp_server_connection` logs a server connecting, disconnecting or failing to connect. `tool_decision` logs whether a call to an MCP tool was allowed or denied, and `tool_result` logs MCP calls that ran without being interrupted.

Identifying detail depends on `OTEL_LOG_TOOL_DETAILS=1`. Without it, `mcp_server_connection` omits `server_name`, and the tool name for user-configured servers is redacted to `"mcp_tool"`. Turn the variable on only if your collector is approved to hold session content.